**Do ordinary reads and edits in my project get checked in Claude Code auto mode, or do they just go through?**

Mostly they go through. Auto mode auto-approves read-only actions and file edits in your working directory. The exceptions:

- Writes to protected paths aren't auto-approved.
- A write inside the working directory that the symlink check resolves to a location outside it prompts you.
- A read from a network path prompts you.
- Reading an artifact someone else made has its own approval cases.

Sessions with server-side classifier review behave differently. The classifier is the model that reviews actions in your place, and in those sessions file edits and read-only shell commands wait for its server-side review and are blocked if it flags them.